**`sandbox_egress_restricted` on Approve Spend Limit Increase Request**

`sandbox_egress_restricted` is the one error code specific to the Claude Admin API endpoint Approve Spend Limit Increase Request. That endpoint, `POST /v1/organizations/spend_limit_increase_requests/{spend_limit_increase_request_id}/approve`, approves a member's pending request for a higher spend limit. The code arrives with HTTP status 403, and a client reads it from `error.details.error_code` in the response body. The general HTTP errors of the Claude API can still occur on the same call.